An integration developer is hand-writing a test stoppage for a machining center and needs to know which basic details it cannot go without.

The downtime record contract in the claude-for-manufacturing plugin (anthropics/claude-plugins-official), which shapes what `breakdown-diagnosis` passes to `daily-production-report`, marks these stoppage fields as required: `contract_version` (an integer), `site`, `asset_id`, `asset_id_verbatim`, `started_at`, `production_day`, `source_system` and `source_ref`. `asset_id` is normalized and is paired with `asset_id_verbatim`, the name as originally written. `started_at` must be a timestamp with a zone; naive timestamps are not allowed. `production_day` is the date the stoppage belongs to under the cross-midnight rule. Those fields in the contract's worked example read:

```yaml
contract_version: 3
site: Fairview
asset_id: HAAS-VF4-02
asset_id_verbatim: "Haas VF4 #2"
started_at: 2026-09-08T09:12:00-04:00
production_day: 2026-09-08
source_system: breakdown_diagnosis
source_ref: "diagnosis/2026-09-08/HAAS-VF4-02"
```

The diagnosis half of the record has required fields of its own.